**Field returns as `{}` in Claude structured outputs**

*I declared one field as an object and expected Claude to fill in whatever keys fit. I get an empty object back. How do I fix it?*

There are two fixes in Claude structured outputs, depending on what you know in advance. If you know the keys, list them in the object's schema:

```python
{
    "type": "object",
    "properties": {"name": {"type": "string"}},
    "required": ["name"],
    "additionalProperties": False,
}
```

If you don't know the keys, for example because they vary from one input to the next, use an array for that field in place of the object.